**Comparison: three IDMP Plugin skills and the distinctions they keep**

The Claude plugin marketplace lists the IDMP Plugin as a TDengine IDMP plugin whose packaged skills serve discovery, schema inspection and safe operational workflows. Three of those skills have descriptions that state what the skill does and also name related things that it keeps apart.

| Skill | Subject | What it is used for | What it keeps distinct |
|---|---|---|---|
| `idmp-annotation` | Element annotations | Reading and writing them | Element annotations and event annotations |
| `idmp-dashboard` | Dashboards | Listing them, reading details, updating layout and order, templating stable dashboards | Dashboard lifecycle and panel lifecycle |
| `idmp-data` | Data import/export | Inspecting exportable root elements, reviewing import/export records, downloading artifacts | Package export, artifact download and import flows |

The kind of distinction differs from row to row. For `idmp-annotation`, the line runs between two kinds of annotation: the skill works on those that belong to elements and does not mix them with those that belong to events. In `idmp-dashboard`, the line runs between two lifecycles, with dashboards treated separately from panels. The `idmp-data` skill draws a three-way distinction, since exporting a package, downloading an artifact and importing are each a different flow.

Two descriptions also qualify their objects. Templating in `idmp-dashboard` applies to stable dashboards, and the root elements that `idmp-data` inspects are the exportable ones.